**Priority Tier commitments don't extend to Claude Opus 5.6**

Priority Tier isn't among the things Claude Opus 5.6 supports. This is relevant to organizations migrating Messages API workloads from Claude Opus 4.8, 4.7, 4.6, 4.5 or 4.1. If yours holds a Priority Tier commitment, capacity for Claude Opus 5.6 has to be planned separately from it. The change is one of those that can affect an application even when all of its requests succeed.